Devon is a partner at a three-person accounting firm in Ohio. While browsing the Claude marketplace for finance tools, he comes across a bill-payment plugin from a company he barely knows. Before going further, he wants to learn who is behind it and whether it serves firms like his.

The company is Melio, and its Claude marketplace listing describes it as "a Xero company." According to that listing, Melio helps U.S. small businesses and accounting firms with three jobs: paying bills, getting paid, and managing cash flow. Devon's practice falls within that stated audience, since it is an accounting firm in the United States. On scale, the listing says Melio is "Trusted by over 100,000 businesses." That figure is Melio's own claim, made on its marketplace page.